A developer at a recipe-publishing company ships an internal bundle of commands and skills for editors, writing release notes for each update. Before the next upload she asks whether the descriptive text around the bundle gets the company's key, or only the files.

For Claude Enterprise organizations with a customer-managed encryption key (CMEK), plugin versions in the Plugins API are encrypted with that key. Each version's files are covered, and so are its display name, description, version number, release notes and list of components, such as its skills and commands. Her release notes therefore get the same key as the files.

Security posture attestations are treated more narrowly. Only the comments on an attestation are encrypted with the customer's key, and the rest of each attestation is not. Her inventory should record attestation comments and the remaining attestation data separately.